**Revision R and requests that declare R or later**

In SEP-3392 (created 2026-09-25), R is the specific core protocol revision, for example `2027-01-01`, in which a promoted Model Context Protocol extension's feature becomes part of the core protocol. After R is released, any request that declares R or a later revision gets the feature as core behavior. This holds whether or not the extension identifier is advertised. A server responding under R or later therefore does not need to advertise the extension or respond with it.